# Design note: one restricted subagent, two SDK languages

A team that runs both Python and TypeScript services on the Claude Agent SDK can define the same subagent in each. A subagent is a separate agent instance that Claude invokes through the `Agent` tool, and its `tools` field bounds what it can do.

**Python.** `ClaudeAgentOptions` and `AgentDefinition` come from `claude_agent_sdk`, and the options object is passed to `query()`.

```python
from claude_agent_sdk import query, ClaudeAgentOptions, AgentDefinition

options = ClaudeAgentOptions(
    allowed_tools=["Read", "Grep", "Glob", "Agent"],
    agents={
        "code-analyzer": AgentDefinition(
            description="Static code analysis and architecture review",
            prompt="Analyze code structure without making changes.",
            tools=["Read", "Grep", "Glob"],
        )
    },
)
```

**TypeScript.** `query()` comes from `@anthropic-ai/claude-agent-sdk`, the option name is `allowedTools`, and the definition is a plain object.

```typescript
import { query } from "@anthropic-ai/claude-agent-sdk";

for await (const message of query({
  prompt: "Analyze the architecture of this codebase",
  options: {
    allowedTools: ["Read", "Grep", "Glob", "Agent"],
    agents: {
      "code-analyzer": {
        description: "Static code analysis and architecture review",
        prompt: "Analyze code structure without making changes.",
        tools: ["Read", "Grep", "Glob"]
      }
    }
  }
})) {
  if ("result" in message) console.log(message.result);
}
```

**Decision: always write `tools` for a restricted role.** A definition without the field has full access and inherits every tool available to subagents. Omission is therefore reserved for roles that should be unrestricted.

**Decision: pick lists by role.** The analyzer above only reads. A test runner gets `Bash`, `Read`, `Grep`, which lets it run commands and analyze output. A subagent that changes code gets `Read`, `Edit`, `Write`, `Grep`, `Glob`, which gives full read/write access without command execution. For any listed set, enabling `memory` adds Read, Write, and Edit, which matters for the analyzer and the test runner.